Two editors at a recipe site want an agent to draft articles against their standards. One has three lines of criteria that change with each job. The other keeps a long house style guide as a file.

Both can use the `user.define_outcome` event in Claude Managed Agents (beta, header `managed-agents-2026-04-01`), which states a goal together with a `rubric`, the criteria for the work. The `rubric` is required and takes one of two forms. Short criteria fit inline as text:

```json
{
  "type": "user.define_outcome",
  "description": "Write a weeknight pasta article",
  "rubric": { "type": "text", "content": "Metric units. Under 800 words. Lists substitutions." }
}
```

The style guide fits the file form, which references a file by ID:

```json
"rubric": { "type": "file", "file_id": "file_01..." }
```

Sending only a `description` is not enough, since one of the two rubric forms must be present.